**A Slack beta that ended for Team and Enterprise plans**

Organizations on a Team plan or an Enterprise plan saw the beta label removed from one of Anthropic's Slack offerings on December 10, 2026. The notes for Claude Code version 2.1.345 recorded the step to general availability for those two plans. The product that left beta was Claude Tag in Slack.